**My teammate says they were in the middle of logging in to Claude Code when I signed them out over a lost phone. Should I run the Claude Enterprise sign-out again?**

Yes. If the person was signing in to an app such as Claude Code, send `POST /v1/organizations/users/{user_id}/sign_out` (in beta) again after 5 minutes. The same applies when the audit log export or Activity Feed shows a sign-in after your first request, so check one of those after every lost-device sign-out.

If you can't send the request, an owner can repeat the **Sign out everywhere** action on the Members page of claude.ai organization settings. Warn your teammate first, because the repeat also signs them out of any session that they have started since.